**`AbortError` omits the prompt generator's message (TypeScript)**

The `AbortError` thrown by the `for await` loop over `query()` in the TypeScript Claude Agent SDK doesn't include the error message of an async prompt generator that threw. To see that message, wrap the generator's body in `try`/`catch`, log the caught error, and rethrow it:

```typescript
async function* prompts() {
  try {
    // yield your messages here
  } catch (err) {
    console.error(err);
    throw err;
  }
}
```

Once the logged error is visible, fix it.